**Q: Okta provisioned everyone into Claude via SCIM with no trouble, yet people can't log in. Any idea why?**

A common cause is an email mismatch between the two halves of the Okta app. SCIM (which provisions accounts) and SAML (which signs people in) must read email from the same Okta field, and the typical mistake is SCIM using `user.login` while SAML uses `user.email`. Open the Claude app in Okta, go to **Attribute Mappings → To App**, and confirm that the email attribute maps to `user.email`, the same field your SAML assertion uses. This applies to Claude Enterprise plans and eligible Console organizations, where SCIM is available. The Help Center article "Okta SSO/SCIM email mismatch" covers the problem further.